**Q: I have no functions to call. I just want output in a certain JSON shape, so tools are irrelevant to me, aren't they?**

They can still help. Tools in the Claude API suit workflows that run client-side tools and functions, and they also apply more generally whenever you want the model to produce a particular JSON structure of output.

A tool definition's `input_schema` is a JSON schema for the `input` the model produces in `tool_use` content blocks. Describe your desired structure there, and read it from `input` when the model uses the tool. For instance, a `get_stock_price` tool whose schema has a `ticker` string could yield `"input": {"ticker": "^GSPC"}`. Returning a `tool_result` block afterward is optional. This also works in Message Batch requests, where `tools` belongs in each request's `params`.